Priya runs a two-person studio that builds a booking app for yoga teachers. Her clients want it on phones, in the browser and on a front-desk laptop, and she wants to maintain only one set of code. She works in Flutter and would like Claude to have tools made for that work.

Dart and Flutter is the official Claude plugin for Dart and Flutter, and it is listed in the Claude plugin marketplace at claude.com/marketplace/plugins/dart-and-flutter. It installs two things: Flutter/Dart Skills and the Dart MCP server. The listing describes their purpose as building natively compiled applications for mobile, web, desktop and embedded devices from a single codebase. That covers all three of Priya's targets, plus embedded devices. To get the plugin, she opens its marketplace page and selects "Add to Claude".